Priya, a backend developer, adds `"diffTool": "terminal"` and `"copyOnSelect": false` to her project's `.claude/settings.json`, restarts Claude Code, and finds that nothing behaves differently. The values are valid, but the file is wrong.

Claude Code treats six keys, `autoInstallIdeExtension`, `claudeInChromeDefaultEnabled`, `copyFullResponse`, `copyOnSelect`, `defaultToAgentsView` and `diffTool`, as global config keys. Global config means the file `~/.claude.json`, which is separate from the settings files. Claude Code ignores these six keys in any `settings.json`, whether it belongs to the user or the project.

Priya fixes the problem by moving her two entries into `~/.claude.json`:

```json
{
  "diffTool": "terminal",
  "copyOnSelect": false
}
```

Editing that file by hand works, and Claude Code and its `/config` menu write most global config keys on their own.